One organization is all that a new key covers when it is created anywhere other than admin.claude.com, and its access is settled at the moment of creation. An owner planning Compliance API access should therefore decide on coverage first and create the key second. These rules apply to the Compliance Access Key, a key type that organizations outside a Claude Enterprise tenant cannot get.